**Table references by dialect in the data-context-extractor skill**

The SQL dialect reference of the data-context-extractor skill (data plugin, Anthropic's knowledge-work-plugins repository) gives a table-naming form for each of five dialects. BigQuery wraps project, dataset and table together in backticks. Snowflake uses database, schema and table. PostgreSQL/Redshift uses schema and table, lowercase by convention. Databricks/Spark SQL uses three parts under Unity Catalog or two parts otherwise. MySQL puts backticks around the database and the table separately.

```
BigQuery:              `project.dataset.table`
Snowflake:             DATABASE.SCHEMA.TABLE
PostgreSQL/Redshift:   schema.table
Databricks/Spark SQL:  catalog.schema.table  (Unity Catalog) or schema.table
MySQL:                 `database`.`table`
```